**`--allowedTools` and `--permission-mode dontAsk`**

In a scripted Claude Code run, `--allowedTools` pre-approves the tools you list. `--permission-mode dontAsk` handles the remainder by refusing most other calls that would have prompted for permission. Note the word "most": it doesn't describe every such call. The two flags are used together like this:

```bash
claude -p "prompt" \
  --allowedTools "Read,Edit,Bash(git add *),Bash(git commit *)" \
  --permission-mode dontAsk
```